**I removed a range from our Claude IP allowlist five minutes ago through the Admin API, the call succeeded, and machines in that range still get through. Did it fail?**

Probably not, since five minutes is inside the normal delay. Edits made with the beta IP allowlist Admin API can need as long as 15 minutes to reach your traffic, and that holds for removals as much as for additions. Certain connections in Claude Enterprise take longer still.

Because of the delay, a mistake may not show up right after the write. Keep monitoring your applications for 403 responses while the change applies. If they reveal an address you overlooked, read the list again and send an update that includes it.